`user.custom_tool_result` returns a custom tool's output to a Claude Managed Agents (beta) session. Its `custom_tool_use_id` is the `id` of the `agent.custom_tool_use` event being answered, and its `content` holds a text block with the output. In the Python SDK you send it with `client.beta.sessions.events.send`. A result that comes late can be refused, so wrap the send and catch `anthropic.BadRequestError`. Here `result` is the text your tool produced.

```python
try:
    client.beta.sessions.events.send(
        session_id,
        events=[
            {
                "type": "user.custom_tool_result",
                "custom_tool_use_id": event.id,
                "content": [{"type": "text", "text": result}],
            },
        ],
    )
except anthropic.BadRequestError as error:
    print(f"Answer to {event.name} refused: {error.message}")
```